**Filtering Salesforce records in a SOQL `WHERE` clause**

To filter records by what another query returns, SOQL places an inner `SELECT` inside the condition, as in `WHERE AccountId IN (SELECT AccountId FROM Opportunity WHERE ...)`. Anthropic's claude-tag-plugins salesforce plugin files this form under semi/anti-joins. For a multi-picklist field the choices are `INCLUDES` and `EXCLUDES`, and for pattern matching on strings there is `LIKE` with the `%` wildcard. Parentheses group conditions joined by `AND`, `OR` or `NOT`. The remaining SOQL operators are `IN (...)`, `NOT IN (...)`, `=`, `!=`, `<`, `<=`, `>` and `>=`.

```
SELECT Id FROM Account WHERE Name LIKE 'acme%' AND Industry='Tech'
```